Untagged spend, meaning usage with no value for a given project tag, can be isolated in a Claude Platform usage or cost report. If the result unexpectedly covers all usage, check that the organization has created the key, because that is what happens with an unknown key; a real value on an unknown key matches nothing at all. In the Usage and Cost Analytics API (beta `analytics-usage-cost-2026-08-24`), the mechanism is an empty entry, `tags[claude_project][cost_code][]=` in a URL or an empty string through the SDK or `ant` CLI:

```json
{"claude_project": {"cost_code": [""]}}
```